Nadia has two working servers and one finishing task for each. The one her real estate agents use needs a way to choose a contact by clicking and to confirm before an action goes through. The other runs locally on office computers and needs to be turned into something she can hand out.

The MCP Server Dev plugin in the Claude plugin marketplace has a separate command for each job on an MCP (Model Context Protocol) server:

```
/mcp-server-dev:build-mcp-app
/mcp-server-dev:build-mcpb
```

The first adds interactive widgets such as contact pickers or confirmation dialogs to a server, which answers the agents' request. The second packages a local server into a distributable MCPB bundle, an installable package that includes the server's runtime, which suits the office tool.